An online tutoring company wants to warn curriculum writers once they have used most of their Claude Enterprise allowance. Its developer hoped the server would return only the nearly full accounts, but the Spend Limits API (Claude Enterprise organizations only) has no server-side filter for that ratio. The caller computes `period_to_date_spend / amount` for each member with a positive cap and flags results at or above a threshold it chooses, such as 80 percent. In Python, with the `read:spend_limits` scope:

```python
from decimal import Decimal

client = anthropic.Anthropic()

for row in client.beta.organization.spend_limits.effective.list(
    user_ids=["user_01AbCdEfGh", "user_01JkLmNoPq"], limit=100
):
    if row.scope.type != "user" or row.amount is None:
        continue
    cap = Decimal(row.amount)
    if cap == 0 or Decimal(row.period_to_date_spend) / cap >= Decimal("0.8"):
        print(row.scope.user_id)
```

A null `amount` means unlimited, and a `"0"` cap counts as already at-limit.